**Q: I think I've found a memory leak in Claude Code and I'd like to report it properly. `/heapdump` gave me two files. Should I upload both so the maintainers have everything?**

Upload just one. Open a GitHub issue at https://github.com/anthropics/claude-code/issues and attach only the file ending in `-diagnostics.json`. It carries the statistics behind the summary that `/heapdump` printed, and it has no conversation content or credentials.

Leave the `.heapsnapshot` file out. It includes names from your data, such as file names, and if you used `--with-text` or a Claude Code version earlier than v2.1.359, it also contains your full conversation and credentials. When the summary says most memory is native, include its leak indicators in your report.